# Worked example: the life of an MCP interest group

Suppose Priya and Tom want a standing forum in the Model Context Protocol (MCP) project to collect use cases on a topic that no current group covers. They have no deliverable in mind, so they choose an interest group, the kind of MCP group that identifies and discusses a problem and is led by Facilitators.

**Proposal.** Priya joins the MCP Discord (discord.gg/modelcontextprotocol) and fills out the creation template in the `#wg-ig-group-creation` channel. A Core Maintainer reviews the proposal. Priya and Tom, as the intended Facilitators, and the group itself all need sponsorship, on the same terms that apply to a working group.

**Charter.** With sponsorship in place, organizing the group becomes the Facilitators' job. They submit a charter by the process that working groups use, and their charter file goes under this directory:

```
docs/community/interest-groups/
```

**Amendment.** Some months later Tom wants to reword part of the charter. As a Facilitator he is entitled to propose the change, as a Core Maintainer would be. He cannot approve it himself in that role, because approval belongs to the Core Maintainers. The approved change is then recorded in the charter's Changelog.

**Retirement.** Eventually discussion dries up. An MCP interest group that is no longer active, or no longer needed, may be retired by Core Maintainers or Lead Maintainers. When that happens to Priya and Tom's group, its documentation is archived and its channels are marked inactive.